**Q: We've built meeting analytics before, and the merge step always matters. My understanding is that the Zoom plugin's example AI pipeline joins its parallel branches again before anything is saved or displayed. Is that so?**

Yes. The example AI pipeline architecture in the Zoom plugin's AI Integration guide, a partner-built plugin in Anthropic's knowledge-work-plugins repository, has three processing stages working on a Zoom meeting's real-time media streams (RTMS): speech-to-text, face/OCR (optical character recognition) detection, and an NLP (natural language processing) pipeline. All three send their output to one component called the Results Aggregator, which collects transcripts, sentiment and action items. The aggregated results then pass to the final stage, labelled "Storage / Dashboard". In this example, none of the three stages connects directly to storage or the dashboard.